`VIDEO_SINGLE_INDIVIDUAL_STREAM` is the value that the video `data_opt` field takes when a Zoom RTMS integration wants a single participant's camera stream. The Zoom plugin for Claude lists two further steps: subscribe to `PARTICIPANT_VIDEO_ON` / `PARTICIPANT_VIDEO_OFF`, and send `VIDEO_SUBSCRIPTION_REQ` with the chosen `user_id`. A new subscription overrides the previous participant stream, and RTMS currently supports only one such stream at a time.